**Q: I'm new to supporting our GC and want to prepare before we run setup. Which governance topics come up in the Public Company part of the corporate-legal plugin's cold-start interview?**

Prepare for four. The cold-start-interview skill, which configures the corporate-legal plugin from Anthropic's claude-for-legal repository, first asks about the disclosure committee: whether a formal one exists, who sits on it (CFO, CAO, IR, Legal or others), and whether it meets quarterly before earnings or as needed. Next come §16 reporting and the insider trading policy. The last topic is earnings calls, where it asks what legal does in preparation, such as reviewing scripts, preparing Q&A, something else or nothing directly, and how far ahead of the call you're usually involved.